To bring stopped, autoscaled servers back on Kubernetes, self-hosted Claude Managed Agents needs autoscaling switched off temporarily and two replicas requested. You do this by appending `--set server.autoscaling.enabled=false --set server.replicas=2` to the server's `helm upgrade` command, including on every retry after a failure. Wait for the servers to become ready. A second `helm upgrade` with neither option restores autoscaling, and for a short time only one server runs.